**Q: Which stop reasons should my switch statement cover after leaving Claude Opus 4.1 for Claude Opus 5.6? I saw `model_context_window_exceeded` in a log and have no case for it.**

A: Add one. In the Messages API, `model_context_window_exceeded` means the response stopped because it filled the context window. Claude Opus 5.6 accepts a request whenever the input fits that window, so a response can reach the limit partway through, and code carried over from Claude Opus 4.1 has to handle that outcome. With the Python SDK, test `stop_reason` on the returned message:

```python
response = client.messages.create(...)

if response.stop_reason == "model_context_window_exceeded":
    # Handle context window limit appropriately
    pass
```

What goes inside the branch is up to your application.